**Q: Same security, two rows in one Schwab account. Why, and what should the output show?**

Schwab lists a security once for each way it is held. A single holding can therefore come back in more than one row, for example one of type Cash and another of type Margin.

The output should show one holding. The Schwab read rules in Anthropic's Claude for Financial Advisors plugin tell Claude to combine the rows by adding their quantities, their market values and their percentages together. Claude then states in the read's `notes` which holdings it combined.